Which arguments must Claude supply to a Ruby tool, and which may be left out? With the Claude API Ruby SDK's tool runner (beta), the answer is written field by field: `required` marks a mandatory parameter and `optional` marks one that can be omitted. Every declaration also carries a type and a description given with `doc:`. A parameter restricted to a few choices uses `Anthropic::InputSchema::EnumOf`. These declarations belong in a subclass of `Anthropic::BaseModel`, the tool's typed input schema.

```ruby
class BookTableInput < Anthropic::BaseModel
  required :guests, Integer, doc: "Number of guests"
  optional :seating, Anthropic::InputSchema::EnumOf["indoor", "outdoor"],
           doc: "Preferred seating area"
end
```